The Claude Code desktop app provides a desktop view of all your parallel sessions. Parallel sessions are multiple Claude sessions working on different tasks at once. The desktop view is available in addition to commands that check on running work, such as `claude agents`, which opens agent view (a research preview) for background sessions.